An operating partner is about to coordinate lawyers, accountants and consultants on an acquisition. A generic template would miss what matters in the target's industry, and he also needs to see which items are done and which are still open.

The `dd-checklist` slash command in the private-equity plugin of Anthropic's anthropics/financial-services repository addresses both needs. The command's instruction to Claude reads:

```
Load the `dd-checklist` skill and generate a comprehensive, sector-tailored due diligence checklist with status tracking.
```

The command and the skill share a name: running the command tells Claude to load the `dd-checklist` skill first and then produce the list. "Sector-tailored" answers his worry about a generic template, and "status tracking" answers his need to follow progress. Under the repository's terms, he remains responsible for verifying the output.